A city clerk's draft ordinance has been revised in several rounds, and he wants evidence that each requested wording change landed. The redlining workflow of the docx skill in the resume-generator demo of anthropics/claude-agent-sdk-demos, which applies edits as tracked changes, ends with a final verification of the complete document.

Claude first converts the packed file to markdown:

```bash
pandoc --track-changes=all reviewed-document.docx -o verification.md
```

It then searches that output to verify that all changes were applied correctly:

```bash
grep "original phrase" verification.md  # Should NOT find it
grep "replacement phrase" verification.md  # Should find it
```

The search for the original phrase should come back empty, and the search for the replacement phrase should find it. The step has one more requirement: Claude checks that no unintended changes were introduced.